To keep stored reasoning usable with Claude Haiku 5.5, resend each saved conversation from the same account that originally generated it. Consider a backend where account A creates a conversation, the messages go into a store shared across customers, and an unlinked account B later picks them up. Account B's Messages API request succeeds, yet the API has already stripped the thinking blocks (the blocks carrying Claude Haiku 5.5's reasoning) from it. The silent loss comes from replaying thinking blocks through an account other than the one that produced them or one linked to it.